Technicians often reveal that a fault was never really solved through small words in their work-order notes. "Again" carries the most signal of any single word; "still," "same as last time," "temporary fix," and "needs proper repair when we have time" send the same message that the issue is open. This list of telltale wording in maintenance close-out notes comes from the evidence reference of breakdown-diagnosis, a skill in Anthropic's Claude for Manufacturing plugin, which asks Claude not to skip over such phrases.